Changing which tools Claude can use partway through a Messages API conversation is a beta capability, so a beta header must switch it on. Model support matches mid-conversation system messages (`role: "system"` entries inside `messages`), which includes `claude-opus-5-6` and `claude-haiku-5-5`. Where the platform takes both available headers, the choice is `inline-tools-2026-09-15`. The other header that enables mid-conversation tool changes is `mid-conversation-tool-changes-2026-07-01`.